**Both problems at once on our Claude Enterprise MCP tunnel: an unrecognized certificate, and our own CA shows as revoked. Which case wins?**

The unknown certificate, because the Owner follows the first case that applies. A certificate or token is unknown when no cluster or host uses it and no Owner recognizes it. Revoke it, unless the exception for an unrecorded certificate authority (CA) that a running proxy might still serve rules that out. Either way, respond to a compromised MCP tunnel.

The second case applies when nothing is unknown but your CA was revoked. Calls fail until the CA is replaced. If a connect token leaked, have new connect tokens deployed first, then ask the engineer to follow the steps for a revoked CA.